`references/charts.md` is the charts reference of Anthropic's claude-tag-oncall plugin, kept in the GitHub repository anthropics/claude-tag-plugins. It fixes the shapes of three figures. The time chart shows where the wall-clock of one thing with an id went, with a stalled / slowed-down / just-long verdict. The volume graph plots one metric over time as a rate, with the incident window and threshold marked. The ingress/egress graph compares traffic in and out per boundary and breaks the change down by source→destination. The file defines chart shapes only; data comes from whatever the session can read.